Two aims drive Anthropic's legal summarization guide. The first is to extract key information from legal documents, and the second is to expedite research. The guide pursues both by having Claude summarize the documents. It is an in-depth production guide, part of Anthropic's collection on building common use cases with Claude.